**`message_stop` as a completeness check in PHP streams**

`message_stop` is the event to look for when confirming that a Claude API stream finished in the Anthropic PHP SDK. The check matters because a server that closes the connection mid-stream makes the stream end with no error at all. Other mid-stream drops can raise the HTTP client's own exception instead of an SDK class. With Guzzle 7, for example, a connection reset raises PHP's `\RuntimeException`.